**Design note: citations and sign-off in the Legal plugin's /brief skill**

The `/brief` skill comes ready-built in the Legal plugin for Claude Cowork and is based on how a working legal team uses it. It knows two things about a team: where earlier decisions are kept and how its reviews are laid out. When it writes back what was concluded, every claim carries a citation.

**Shape of the output.** A topic brief, the answer to one specific question, is kept short and has three parts: the prior decision, what has changed since, and the places where the two don't line up. It also lists which parts of the earlier review the question affects. Each point links to the exact source behind it, so the reader can check it personally.

**Who is responsible.** The brief answers quickly, but the person who asked is the one signing the reply. Before acting, that person reads the source behind the finding they will rely on:

1. Locate what the question reopens, using the brief's list of affected parts.
2. Click the citation attached to the claim that matters, which leads back to its source section.
3. Read the line there and confirm the brief quoted it correctly.
4. Make the call, having now read the source.

**Checking the skill itself.** Citations also serve as the test when the skill is first customized for a team. The user runs `/brief` on a question with a known answer, inspects the citations, and has Claude fix anything that came out wrong.